**blaxel-cli and blaxel-sdk Compared: What Each Skill Deploys**

The Blaxel plugin, found in the Claude plugin marketplace, supplies agent skills for building and deploying AI workloads. It ships with two of them. One is the Blaxel CLI skill, identified as blaxel-cli, and the other is the Blaxel SDK skill, identified as blaxel-sdk. Both descriptions in the marketplace listing cover deployment, and they overlap in part.

| Item | blaxel-cli description | blaxel-sdk description |
|---|---|---|
| Agents | Deploys agents | Covers deploying AI agents |
| MCP (Model Context Protocol) servers | Deploys MCP servers | Covers deploying MCP servers |
| Jobs | Deploys jobs | Covers deploying batch jobs |
| Sandboxes | Deploys sandboxes | Creates cloud sandboxes |
| Agent Drives | Not named | Covered |

Agents, MCP servers, jobs and sandboxes are common ground, although the wording differs: blaxel-cli is described with the plain word "jobs," while blaxel-sdk is described with "batch jobs." Agent Drives are mentioned only for blaxel-sdk, alongside the AI agents, MCP servers and batch jobs that the skill covers in addition to cloud sandboxes.

Two traits are stated only for blaxel-cli. First, it works from the command line, managing Blaxel resources with the bl CLI (command-line interface). Second, it installs the Blaxel CLI if the tool is missing. The description of blaxel-sdk is framed around a situation instead of a tool: it is to be used when creating cloud sandboxes, with the other deployment topics covered as well.